**Can I park these failed requests and replay them tomorrow?**

*Our dead-letter queue holds failed Claude Fable 5.2 calls and replays them the next morning. Some carry a 400 saying a thinking block is "bound to a different conversation". I assume those recover with time.*

They won't recover. That 400 means the system prompt, tool list or an earlier message changed after the thinking block was produced, so the fault is in the request body, and resending the same body never clears it. The `count_tokens` endpoint can return the same 400, so expect it there as well if your queue counts tokens before replaying.

Change the request first: strip the affected thinking blocks and retry once, or set `thinking.block_binding.prefix_mismatch_behavior` to `"drop_block"` under beta `thinking-binding-controls-2026-08-01`.